**Q: List org users and kick one out, Anthropic Go SDK. Which calls?**

Both are on the beta service `client.Beta.Organization.Users`. `List` takes an `anthropic.BetaOrganizationUserListParams` value, calls GET /v1/organizations/users and gives back a `*pagination.Page[anthropic.BetaOrganizationUser]`. `Remove` takes just the context and the user ID string, with no params struct, and calls DELETE /v1/organizations/users/{user_id}. Its result is a `*anthropic.BetaOrganizationUserRemoveResponse`, which is a different type from the user objects in the list. The method is named `Remove`, even though the HTTP verb is DELETE.

```go
// query is an anthropic.BetaOrganizationUserListParams value
page, err := client.Beta.Organization.Users.List(ctx, query)

removed, err := client.Beta.Organization.Users.Remove(ctx, userID)
```